**Why does my `ResultError` say its subtype is "success"?**

I've been branching on `e.subtype` in the Python Agent SDK to tell a refusal from an API failure, and both come back as `"success"`. How do I separate them?

**Answer:** The subtype doesn't distinguish those cases, because a refusal and a failed final API request both usually arrive with subtype `"success"`. Look at `stop_reason` in `e.data` first, then at `e.terminal_reason`, and fall back to the subtype only for the remaining cases. Catching `ResultError` takes Python Agent SDK 0.2.140 or later.

```python
import asyncio
from claude_agent_sdk import query, ResultError

async def main():
    try:
        async for message in query(prompt="Hello"):
            print(message)
    except ResultError as e:
        if e.data.get("stop_reason") == "refusal":
            print(f"Model declined to respond: {e}")
        elif e.terminal_reason == "api_error":
            print(f"API request failed: {e}")
        else:
            print(e.terminal_reason or e.subtype)

asyncio.run(main())
```